A solar-panel installer kicks off an agent that drafts roof layouts, and office staff only need a nudge when a session changes state. The home-made fix is a spare laptop that checks every open session once a minute.

Claude Managed Agents offers three ways to receive events: streaming, polling and webhooks. Webhooks fit here because the traffic goes the other way. Anthropic sends a POST to your own endpoint when a session makes a state transition, so nothing has to keep asking.

The endpoint must be HTTPS, and you register it in the Console. Each payload is HMAC-signed. Payloads are also thin: they contain IDs only, so the roof layout will not be in the request body. To read what the agent did, the handler can list the session's events with `GET /v1/sessions/{id}/events`.